**Reading or changing a single memory store**

A change to an existing memory store travels as a POST to /v1/memory_stores/{memory_store_id}; PUT and PATCH are not the verbs used. Fetching that store is a GET on the same URL. Both requests yield a `BetaManagedAgentsMemoryStore`. In the Anthropic TypeScript SDK these operations are in beta: the change is made with `client.beta.memoryStores.update` and the read with `client.beta.memoryStores.retrieve`, each given the store's ID followed by a parameters object (written `params`) on the SDK client `client`.

```ts
// POST /v1/memory_stores/{memory_store_id}
client.beta.memoryStores.update(memoryStoreID, { ...params });
// GET /v1/memory_stores/{memory_store_id}
client.beta.memoryStores.retrieve(memoryStoreID, { ...params });
```